**Empty results after several helpers report back**

After an upgrade, Wen's research dashboard started showing blank cards. Her agent sends several helper agents off to read papers, and when their findings pile up waiting to be handled, some results arrive with no text and zero turns. She suspected dropped work.

This pattern matches a change in version 0.3.321 of the Claude Agent SDK for TypeScript. In auto mode (the `auto` permission mode), queued subagent reports were changed to share one model call. Each report still keeps its own message and its own result. All but the last end in an empty `result` with `num_turns: 0`.

Wen's dashboard should not treat such a result as a failure. It can skip the card when a queued report's `result` is empty and `num_turns` is 0, and display the last result of the group, which is the one exempt from this pattern.